**No change on the attestation, no entry in the Activity Feed**

A member tries to update an attestation on the claude.ai Security posture page and gets a message about its comment. Afterward the attestation is unchanged, and a look through the Activity Feed turns up nothing for the attempt. Both outcomes are expected when the page declines to save because a comment is hidden or could not be loaded. They are the normal results of a refused save, which neither alters the attestation nor produces a feed activity.